Regulatory violations, audit findings and policy breaches are grouped together as Compliance risks in Anthropic's Operations plugin. Budget overruns, vendor cost increases and revenue impact go under the Financial heading, while process failures, staffing gaps and system outages are treated as Operational. These groupings cover half of the six risk categories set out by the plugin's risk-assessment skill in the anthropics/knowledge-work-plugins repository.